`not_available` works as a filter value in `inference_geos[]` on `/v1/organizations/usage_report/messages`, the usage endpoint of Claude Platform's legacy Usage and Cost API for Claude Console organizations:

```text
inference_geos[]=not_available
```

It isolates usage from models older than Claude Opus 4.6 and Claude Sonnet 4.6, that is, those released before February 2026. Such models have no support for the `inference_geo` request parameter, so the report lists their data residency geo as `"not_available"`.